**Q: So I was reading the Zoom plugin's triage questions for the Meeting SDK, and one of them insists on asking web developers which "view" they use. Why does that matter? Web is web, isn't it?**

The Zoom Meeting SDK offers two web views, and they are not interchangeable. Client View (CDN) uses `ZoomMtg.*` with callbacks, while Component View (npm) uses `ZoomMtgEmbedded.createClient()` with promises. According to the triage intake in the partner-built Zoom plugin for Claude, the two have different APIs and different customization limitations. For that reason the intake says to ask explicitly which one the developer is using, and it makes this question the second of its six steps.